Tokens in, tokens out and cost for Claude Managed Agents sessions can be compared side by side in the Console, next to each session's ID, name, status and agent. A Developer or Admin (no other roles have access) narrows the rows with a status or created filter, or looks one up by ID. This is the session list of the Console session viewer. For multiagent sessions, the same viewer gives every thread its own lane in a view called the timeline minimap.